**Q: Isn't `zoom` in Claude's browser toolset just the browser's page-zoom shortcut? I was going to wire it to that.**

No, it's a capture action. In the browser use tool (`browser_toolset_20260801`), `screenshot` captures the viewport and returns it as an `image` block. `zoom` returns an `image` as well, but of one cropped area that your executor upscales, giving Claude a closer look at small text or controls.

The area arrives as `region`, written `[x0, y0, x1, y1]` in viewport pixels:

```json
{ "region": [100, 200, 400, 350] }
```

These two members are the only ones that require an `image` block in their result. Check the region against your viewport yourself, as the API doesn't.